The `external_storage` events in Claude Platform organization webhooks (beta) come from Anthropic's daily check of customer-owned storage, and that check covers two kinds of bucket. It examines each bucket that a workspace uses for Sealed Safety Data. It also examines each bucket whose status is `draining`, meaning workspaces have stopped using it. For a bucket that receives only Transcripts and Safety Cases, don't rely on these events.